`BetaSystemMessageParam` is the type that the Claude C# SDK uses for a mid-conversation system message on its beta path. A mid-conversation system message is an instruction placed in the message list partway through a conversation while the top-level `System` parameter stays as it was. Outside the beta path, the same job belongs to `SystemMessageParam`.